Skipping the account picker on the Microsoft 365 connector became an option on Windows in Claude Desktop v2.26454.0 (2026-10-06) for third-party deployments. With the option on, pressing Connect used whichever work account was already signed in to Windows. The connector also began displaying the signed-in account and offering a "Use a different account" button. Picker-free sign-in was off unless an administrator changed one key from its default, `disabled`, to `enabled`: `microsoftAuthDefaultAccount`.